**Q: My main agent in the Claude Agent SDK fills up its context doing side jobs. I figured subagents wouldn't help because their whole conversation comes back to the parent. True?**

No. A subagent hands back only its final response. The main agent's context therefore grows by a summary, and the subtask's transcript stays out of it. That makes delegating subtasks one of the recommended ways to keep a long-running agent's context efficient.

Limit the tools as well. Every tool definition takes up context space, so use the `tools` field on `AgentDefinition` to give each subagent only the minimum set that its job needs.